**Q: I'm fairly new to this. If I forget to update something and Claude Opus 4.5 retires, what actually happens to my requests?**

They fail. Anthropic's deprecation notice of November 23, 2026 states that once Claude Opus 4.5 retires on a platform, requests to it on that platform fail. Retirement happens platform by platform. On the Claude API, for example, the date given is January 22, 2027, while AWS lists May 23, 2027 for Amazon Bedrock. The notice advised two steps. First, change Claude Opus 4.5 anywhere you have set it yourself. Second, ask your administrator to change any model that the administrator set. Both kinds of setting need attention before the retirement date on your platform.